Hana asked Claude Code for an orchestrated audit of her clinic-scheduling app's routes, saved the run as a command, and now wants to check that the generated file looks normal before her teammates clone it.

A saved dynamic workflow, a Claude-written script that directs subagents, typically looks like this:

```javascript
export const meta = {
  name: 'audit-routes',
  description: 'Audit every route handler for missing auth checks',
}

const found = await agent('List every .ts file under src/routes/.', {
  schema: { type: 'object', required: ['files'], properties: { files: { type: 'array', items: { type: 'string' } } } },
})

const audits = await pipeline(found.files, file =>
  agent(`Audit ${file} for missing authentication checks.`, { label: file }),
)

return audits.filter(Boolean)
```

The `meta` object names and describes the command. The first `agent()` call lists the files, and its `schema` makes the answer JSON with a `files` array. Next, `pipeline()` starts one auditing subagent per file, passing the file name as `label`. The last line returns the audits after dropping any `null` entries. If Hana's file in `.claude/workflows/` follows this outline, it has the usual shape.